**Q: Do all the MCP URLs in anthropics/financial-services end in `/mcp`? I'm assuming so for Aiera, LSEG, PitchBook, Chronograph, Egnyte and Box.**

Not all of them. Four of those six end in `/mcp`, but the Aiera and Box URLs have no path. The anthropics/financial-services repository lists them as follows:

- Aiera: `https://mcp-pub.aiera.com`
- LSEG: `https://api.analytics.lseg.com/lfa/mcp`
- PitchBook: `https://premium.mcp.pitchbook.com/mcp`
- Chronograph: `https://ai.chronograph.pe/mcp`
- Egnyte: `https://mcp-server.egnyte.com/mcp`
- Box: `https://mcp.box.com`

Each address belongs to a connector, an MCP server that wires Claude to that provider's data. Claude for Financial Services centralizes its connectors in the financial-analysis core plugin and shares them across the other plugins. MCP access may require a subscription or API key from the provider.